**Q: URL and auth for Get Eligibility List on Google Cloud, Anthropic managed?**

Use the `claude.googleapis.com` host with your project in the path, and authenticate with a bearer token from `gcloud`:

```bash
curl https://claude.googleapis.com/v1/projects/$ANTHROPIC_GOOGLE_CLOUD_PROJECT/locations/global/claudeOrganization/invoke/v1/user_profiles/eligibility_lists/$ELIGIBILITY_LIST_ID \
    -H 'anthropic-version: 2026-10-21' \
    -H 'anthropic-beta: platform-efs-attestation-2026-11-05' \
    -H "Authorization: Bearer $(gcloud auth application-default print-access-token)"
```

The Claude API path `/v1/user_profiles/eligibility_lists/...` comes after `locations/global/claudeOrganization/invoke`. The command `gcloud auth application-default print-access-token` supplies the token for the `Authorization` header. Set `ELIGIBILITY_LIST_ID` to the `elst_...` ID of the eligibility list version you want. This is a beta endpoint that reads one version, and only platforms that Anthropic has approved for this can call it.